**Creating an Outcomes rubric from a good example**

An Outcomes rubric, the text that the grader reads in Claude Managed Agents (beta), can be derived from an existing artifact when you have none written. Hand Claude a known-good example of the deliverable and ask for an analysis of what makes it good. Then convert the analysis into criteria. The Claude Cookbook Outcomes guide (May 3, 2026), whose default model was `claude-sonnet-5-5`, stated that this approach reliably beats writing criteria from a blank page.